To supply the client secret for an OAuth token endpoint, Go code creating an MCP credential in a Claude Managed Agents vault follows a nested path. It starts at `Refresh`, continues to `TokenEndpointAuth`, and selects `OfClientSecretPost` on the union `anthropic.BetaManagedAgentsMCPOAuthRefreshParamsTokenEndpointAuthUnion`. At the end of the path the secret is a plain string in `ClientSecret`, a field of `anthropic.BetaManagedAgentsTokenEndpointAuthPostParam`.

```go
Refresh: anthropic.BetaManagedAgentsMCPOAuthRefreshParams{
    TokenEndpoint: "https://slack.com/api/oauth.v2.access",
    ClientID:      "1234567890.0987654321",
    RefreshToken:  "xoxe-1-...",
    TokenEndpointAuth: anthropic.BetaManagedAgentsMCPOAuthRefreshParamsTokenEndpointAuthUnion{
        OfClientSecretPost: &anthropic.BetaManagedAgentsTokenEndpointAuthPostParam{ClientSecret: "abc123..."},
    },
},
```